**Q: We have a big library of in-house skills and also want Word and PDF output from Claude Managed Agents. Do the built-in ones count against a limit?**

They do. A Claude Managed Agents session can have up to 500 skills, and that number covers prebuilt and custom skills combined.

Four prebuilt skills are available, one for each document type: `xlsx`, `docx`, `pptx` and `pdf`. Add them to the agent config when the job produces those artifacts, which in your case means `docx` and `pdf`. Your in-house skills are custom skills, and the config references each by its `skill_id`. With those two prebuilt skills attached, a session has room for 498 custom ones.